A price-comparison service keeps a long-lived browser agent and wants to swap in different settings for each retail customer: another set of enabled tools here, another approval function there. The developer's plan is to build one object at startup and reassign its options between jobs.

That plan doesn't work with the browser and computer toolset classes, which are in beta in Anthropic's Python and TypeScript SDKs. Their constructor options are fixed once the instance exists. This holds for `configs`, `confirm` and `tool_configs` (`toolConfigs` in TypeScript) on both classes, and for the browser-only `url_policy` and `file_policy` (`urlPolicy` and `filePolicy`). Decide the settings before constructing, and when a customer's job needs different ones, construct a new instance of the driver class with those values and pass that instance in `tools`.